**Environment reuse, batching and defaults**

Environment reuse, batching and defaults are examples of execution semantics, and a serving platform or harness can alter them partway through a hill-climbing run on a Claude-powered app. Once that happens, eval rounds can no longer be compared with each other. Two precautions apply. The runner and its dependencies stay pinned for the whole loop, and any semantics the eval depends on, such as one environment per case, are verified from run artifacts instead of being assumed.